**WeWeb plugin: page-building tools**

The WeWeb plugin in the Claude marketplace, which is meant for building WeWeb projects using Claude, lists three tools whose names concern the construction of pages:

```
createPage
addSection
addElements
```

Going by those names, `createPage` creates a page, `addSection` adds a section and `addElements` adds elements. They appear in the listing's tool list alongside tools for styling, tables and workflows.